**Finding the weekly meter reliably**

An operations engineer named Wen wants her TypeScript Agent SDK service to pick the all-up weekly allowance out of the `/usage` report. Her first attempt searches the display text for the word "week".

Each row of `SDKUsageReport.rate_limits.limits` has a field meant for this job. `kind` is the server's meter kind, such as `session`, `weekly_all` or `weekly_scoped`, and an application should classify a row on `kind`, never on a label.

```typescript
const weekly = report.rate_limits?.limits?.find(
  (row) => row.kind === "weekly_all"
);
```

In this snippet `report` is the `SDKUsageReport` carried as `usage_report` on the assistant message that delivers the `/usage` result. For layout, Wen uses a different field: `group`, such as `session` or `weekly`, is the server's row group, and rows render grouped under it in the server's order. The type is experimental and is exported by Agent SDK v0.3.273 and later.